**SubQuestionQueryEngine.from_defaults**

`SubQuestionQueryEngine.from_defaults` creates LlamaIndex's sub-question engine, which breaks multi-document queries into simpler ones, from a list of tools. The class is imported from `llama_index.core.query_engine`. In the Claude Cookbook's Python recipe (March 1, 2024), where Claude Opus 5.5 is the LLM, the only argument passed is `query_engine_tools`, a list of `QueryEngineTool` objects for the Uber and Lyft filings.

```python
from llama_index.core.query_engine import SubQuestionQueryEngine

sub_question_query_engine = SubQuestionQueryEngine.from_defaults(
    query_engine_tools=query_engine_tools
)
```